A DevOps specialist at a logistics startup keeps the company's Claude plugin marketplace repository on gitlab.com and wants it to point at plugin code in other private GitLab projects. One project is under the company's top-level group, and another is under a contractor's personal namespace. In a synced Claude organization marketplace (Team and Enterprise plans), a plugin source of type `url` or `git-subdir` can be private if it is on the same GitLab host as the marketplace repository. On gitlab.com, it must also be under the same top-level group or user namespace as the marketplace repository. The company's project passes, and the contractor's does not. For that one, she copies the plugin folder into the marketplace repository and changes its `source` in `marketplace.json` to a relative path.